The headcount script that Amara wrote for her university research lab keeps reporting exactly 20 people in the lab's Claude organization, although she knows that about 140 have joined.

Her script calls the Claude API's List Users endpoint, `GET /v1/organizations/users`, without saying how many items it wants. The `limit` query parameter controls the number of items per page, and it falls back to `20` when omitted. Any value from `1` to `1000` is allowed, so one request can cover her whole lab:

```bash
curl "https://api.anthropic.com/v1/organizations/users?limit=200" \
    -H 'anthropic-version: 2026-10-21' \
    -H "Authorization: Bearer $ANTHROPIC_API_KEY"
```

An organization with more than 1000 members can't fit on one page. In that case the script passes the response's `last_id` as `after_id` to fetch the following page.